**Q: I want a plain grayscale deck. In the theme-factory skill, Modern Minimalist is the one for that, correct? And what are the first few themes like?**

Correct. Anthropic's theme-factory skill, in the anthropics/skills repository, describes Modern Minimalist as "Clean and contemporary grayscale". It is the fourth of the skill's 10 pre-set themes. The other four among the first five have these descriptions: Ocean Depths is a "Professional and calming maritime theme", Sunset Boulevard has "Warm and vibrant sunset colors", Forest Canopy has "Natural and grounded earth tones", and Golden Hour is a "Rich and warm autumnal palette". All of them can be seen in the skill's `theme-showcase.pdf`.